Noor builds firmware tools and has per-model preferences in two places: her personal Claude Code settings and her project's settings. She reasons that Claude Code either joins the two like permission lists or picks one file's block whole, and she tries to predict the result on that basis.

The key is `modelSettings`, which holds per-model entries, and neither guess describes it. Claude Code combines ordinary list keys such as `permissions.allow` across files, and it takes `fallbackModel` whole from the highest-precedence file. It resolves `modelSettings` one model at a time, together with the `effortLevel` setting.

For Noor, the useful question is which file's value applies to a particular model. She should check each model separately, look at `effortLevel` alongside it, and run `/status` to confirm which settings sources are active in the session.